Tide-table lookups for a marina booking tool sometimes take minutes, and when one returns late, posting the result fails and the whole watcher goes down with the job still unfinished. Claude Managed Agents (beta) runs delegated work in threads, and the server can refuse a `user.custom_tool_result` that arrives after it archived the thread that made the call. That refusal is a 400. A client following dynamic workflow runs should record the tool's name and the error message, then read the next event. In TypeScript:

```typescript
try {
  await client.beta.sessions.events.send(session.id, {
    events: [{
      type: "user.custom_tool_result",
      custom_tool_use_id: event.id,
      content: [{ type: "text", text: result }],
    }],
  });
} catch (error) {
  if (!(error instanceof Anthropic.BadRequestError)) throw error;
  console.log(`Answer to ${event.name} refused: ${error.message}`);
}
```

Python logs the same thing with `f"Answer to {event.name} refused: {error.message}"`.